**Q: When my TRES report is ready, why is Claude supposed to give me a short clickable link and not the actual URL?**

The tres-report-create skill for TRES Finance tells Claude never to paste the raw presigned URL into the chat, because it is long, ugly and full of credentials. Claude is instructed to render a clickable markdown link with short, human anchor text and to put the full URL in the link target:

```markdown
[Click here to download your report](<the full presigned link>)
```

The anchor text may be tailored to the report, as in `[Download your ERP Pre-Sync report (CSV)](<link>)`. The skill also has Claude mention that the link is presigned and expires after a limited window of about 24 hours.